**I have a big spreadsheet of contacts. I'm assuming the audiences skill in Poptin's Claude plugin is how I load them all in?**

That skill isn't meant for it. In the "Email Marketing & Pop Ups - Poptin" plugin for Claude, `manage-poptin-audiences` is intended for audience organization, and its description rules out two uses: bulk contact import and campaign sending. What it does cover is creating, previewing, updating and managing three kinds of things in Poptin: segments, contact properties and subscription topics. It does this work through Poptin MCP. Building a segment and previewing it fits the skill's purpose, while importing your spreadsheet of contacts does not. Sending campaigns belongs to the plugin's `manage-poptin-email-campaigns` skill.